**I'm new to the Claude Platform and would like to try Claude Mythos 5.1. How does my company get access?**

Your organization has to apply for it. Anthropic makes Claude Mythos 5.1 available only to organizations that have been verified through its verification programs, and the way to request access is to apply to the program that covers your use case. The Cyber Verification Program is one example, described at https://support.claude.com/articles/14604842. Start by working out which program matches what you intend to do with the model, then submit your application to that one. Knowing the model ID, `claude-mythos-5-1` on the Claude API, doesn't replace the verification requirement.